**Will your organization permit the EFS key and the bucket's region?**

The Terraform setup for Enterprise Frontier Safeguards (EFS, in beta) customer-owned storage creates a Google Cloud bucket in one region and encrypts it with an `HSM` Cloud KMS key. Three organization policies have to accept that arrangement. To confirm that the region is permitted, inspect `constraints/gcp.resourceLocations`. To confirm that the bucket's project is permitted, inspect `constraints/gcp.restrictCmekCryptoKeyProjects`. To confirm that `HSM` is permitted, inspect `constraints/cloudkms.allowedProtectionLevels`.